Connecting Claude Code to the tools and operating systems that lawyers already used daily was how one startup got the tool into their hands: it brought Claude Code to the lawyers instead of bringing the lawyers to Claude Code. Its CEO said the lawyers hold the best product insights since they are the users, and that Claude Code changed what being a lawyer there meant. The startup is Crosby and the speaker is co-founder Ryan Daniels, as reported in the August 20, 2026 article "The Claude Code guide for startups."